`explanation` and `usage` add detail to the `result` on `span.outcome_evaluation_end` in Claude Managed Agents (beta), the event that ends one grading iteration of an outcome. The first is text describing the result, and the second is an object with four token counts. The event also has an `id` and a `processed_at` timestamp.

```json
{
  "type": "span.outcome_evaluation_end",
  "id": "sevt_01jkl...",
  "outcome_evaluation_start_id": "sevt_01def...",
  "outcome_id": "outc_01a...",
  "result": "satisfied",
  "explanation": "All 12 criteria met: revenue projections use 5 years of historical data, ...",
  "iteration": 0,
  "usage": { "input_tokens": 2400, "output_tokens": 350, "cache_creation_input_tokens": 0, "cache_read_input_tokens": 1800 },
  "processed_at": "2026-03-25T14:03:00Z"
}
```